The example workflow in the scvi-tools skill of Anthropic's Bio-Research plugin ends with two commands. `cluster_embed.py` clusters the trained data in `results/adata_trained.h5ad` using `--resolution 0.8`. After that, `differential_expression.py` takes the model in `results/model`, the clustered data in `results/adata_clustered.h5ad` and the output path `results/de.csv`, and groups cells by Leiden cluster with `--groupby leiden`.

```bash
python scripts/cluster_embed.py results/adata_trained.h5ad results/ --resolution 0.8
python scripts/differential_expression.py results/model results/adata_clustered.h5ad results/de.csv --groupby leiden
```